A doctoral candidate mapping out his calendar asks how long a term as one of Anthropic's student representatives would last, and whether he can still send in an application for this fall.

Claude Campus Ambassadors is a full school year program that runs from September 2026 to June 2027, so a selected student takes on the role for the whole academic year rather than a single semester. The application window was short: it opened September 1 and closed September 12, and Anthropic said it would review applications on a rolling basis. The answer to his second question is therefore no, because the program is closed for Fall 2026.